Lena maintains a support app for a camera retailer. An earlier response included a photo from an outside tool, and she needs to send that photo back in her next request.

The beta Messages API of the Claude Platform covers this with `BetaMCPToolResultContentParam`, which is either a `BetaTextBlockParam` or a `BetaMCPToolResultImageBlockParam`. The second is an image from an MCP tool's result, sent back from an earlier response:

```
BetaMCPToolResultImageBlockParam object
  type: "image"
  source: BetaBase64ImageSource
  transformations: optional BetaImageTransformationsParam or null
```

Lena sets `type` to `"image"` and fills `source` with the image's media type and base64 data. The `transformations` field configures the transformations the server applies to the image before the model observes it. It is optional and nullable, so she can omit it or set it to null.